A floor plan and a plant's data can spell the same machine differently: the drawing may say `Puma 3` where the data says `Doosan Puma 3` under the key `DOOSAN-PUMA-03`. The floor layout in Anthropic's claude-for-manufacturing plugin keeps both spellings visible. The drawing's text goes verbatim in `Label`, gaining a `?` if its read mark is `unsure`; the data's spelling goes in `Asset name`; and the verbatim key goes in `Asset`, which is `-` for an unmapped shape. The machine's area, which must appear in the `Zones` header line, goes in `Zone`.